Consider a long conversation on the Claude Messages API whose cached prefix is worth keeping, while the next turn calls for another effort level. Editing the top-level effort puts the cache at risk, because that change can invalidate some or all of it. The option that changes effort and still retains the cache is per-message effort. It works this way only where the model and the `thinking` setting in use accept the per-message form.